**Data retention exemption for Legacy ZDR organizations**

A data retention exemption lets an organization use supported Covered Models under legacy zero data retention (Legacy ZDR) for internal use. Covered Models are the Claude models that normally require 30-day retention. The exemption is obtained by application, which is open to organizations that already have Legacy ZDR. That application covers the Claude API, Claude Platform on AWS, and Claude Models on Google Cloud (Anthropic managed).